**Consistent classifications without sampling controls**

A developer who wants steady predictions from Claude Haiku 5.5 gets them by narrowing the shape of the answer. In the Claude Cookbook guide "Classification with Claude", the Python classifier requests a single label between `<category>` tags and passes `stop_sequences=["</category>"]` so that generation ends after the label. Adjusting sampling is not an option, since Claude Haiku 5.5 and other current Claude models do not accept the `temperature`, `top_p`, or `top_k` parameters. The guide calls this technique default sampling.